Next month a wind farm operator starts labeling claude.ai work by site. Its maintenance-planning project was upgraded last week, so the developer holds two IDs for it and wonders which one belongs in the config file.

The upgraded project's ID is the right one. An upgrade archives the classic project and creates a project in the new projects experience, and new work runs in that upgraded project. Sending its ID to the project tag endpoints (beta, header `ce-project-tags-2026-10-09`) tags that work.

Testing the old ID wouldn't reveal the mistake, since the endpoints work with both IDs. A tag set with the classic ID after the upgrade stays on the classic project and never reaches the upgraded one.